The AI-powered option of the Finance Email Labeler, a TypeScript listener in the email-agent demo of anthropics/claude-agent-sdk-demos, is commented as applying when `callAgent` is implemented. It sends the email's sender, subject and body to a Claude subagent and labels the message only on a confident finance verdict:

```typescript
const analysis = await context.callAgent({
  prompt: `Analyze this email and determine if it's finance-related:
           From: ${email.from}
           Subject: ${email.subject}
           Body: ${email.body}`,
  schema: {
    type: "object",
    properties: {
      isFinance: { type: "boolean" },
      category: { type: "string", enum: ["invoice", "payment", "statement"] },
      confidence: { type: "number" }
    }
  }
});

if (analysis.isFinance && analysis.confidence > 0.8) {
  await context.addLabel(email.messageId, "Finance");
  await context.addLabel(email.messageId, analysis.category);
}
```